**Q: submit-solution skill, cwc-workshops: what's the flow, start to finish?**

The submit-solution skill in the GitHub repository anthropics/cwc-workshops is an instruction file that walks Claude through helping a StockPilot workshop attendee submit their work. It has five steps, in this order:

1. Ask the attendee about their experience, before touching git.
2. Show them what they are submitting, meaning the diff of `agent-decomposition/agents/starter/agent.py` and their final eval score.
3. Commit and push the change on a solution branch.
4. Open the pull request with the feedback in its body.
5. Confirm, by giving the attendee the PR URL and thanking them.

The PR body in step 4 is filled from the answers gathered in step 1 and the details gathered in step 2.